Before anything is saved for an MCP tunnel on Claude Platform, four things happen: the tunnel is attached (or created, if you gave no tunnel ID), a CA and a server certificate are generated, the CA is registered, and the tunnel token is fetched. Writing the results to the `--output` destination comes last. One command of the setup component covers the whole sequence, `setup init`. MCP tunnels on Claude Platform are in research preview.